An uploaded Excel file accompanied by a mention of ERP sync, roll forward, cost basis, transactions, balances, reconciliation or TRES is one intended trigger for a skill in the TRES Finance plugin for Claude Code. A TRES Finance .xlsx export paired with a request such as "any issues", "anything interesting", "what does this show", "walk me through", "look at", "audit", "check", "review", "summarize" or "analyze" is the other. Either case is meant to start tres-report-analyzer, which writes a findings summary of the report.